Labels such as `question-1` tie every answer to a row in a driving-school quiz database. When rebuilding declined items for a second bulk run, the developer wonders whether to invent fresh labels and where the new model's name goes.

A retry item for Claude Message Batches in the Anthropic Python SDK reuses the refused entry's `custom_id`, so the labels stay as they are. The call itself, including the new model, goes inside `params`:

```python
retries.append(
    {
        "custom_id": entry.custom_id,
        "params": {
            "model": "claude-opus-4-8",
            "max_tokens": 1024,
            "messages": [
                {"role": "user", "content": prompts[entry.custom_id]},
            ],
        },
    }
)
```

Here `entry` is a result from the first batch that was `succeeded` with the stop reason `refusal`, and `retries` is the list for the second batch. `prompts` is the app's own dict keyed by `custom_id`, needed because results omit the original request. Any settings in `params` must fit the second model.